**I've built container platforms before, so a homegrown sandbox for Claude's tool-calling scripts looks like a weekend job. Am I missing a catch?**

Probably the communication layer. Self-managed sandboxed execution, where you implement the programmatic tool calling pattern in your own restricted container, is complex to build and maintain. You manage the infrastructure and also the inter-process communication.

External resources add another piece. Suppose the sandbox blocks network egress and one of your functions queries a remote inventory service. That call can't run inside the container, so you need a protocol for running it outside the sandbox.

In return, you get safe programmatic tool calling on your own infrastructure and full control over the execution environment. Choose it when security is critical and Anthropic's managed solution doesn't fit your requirements.